**Surely `Team` and `team` are the same tag key in Claude's Admin API? My script changes the case of names before sending.**

They aren't the same. In the project tags beta of the Claude Admin API, each name that you send in `tags` must match a tag key's `key` exactly, and case counts. If the key is `team`, then `Team` doesn't match it, so send names as they are defined.

Values are compared by the same exact rule, which makes `Research` and `research` different values. Unicode form matters too: text that reads identically but arrives in two Unicode forms counts as two values. Watch for that when accented names come from different systems.